**Q: Our service has both a legacy compatibility option and a debug option. What would Claude Security's config audit call the risks those tend to create?**

Two patterns in the Configuration Interaction Audit, part of the Claude Security plugin's attack-surface-analysis skill, cover those cases. A fallback downgrade is a strict option paired with a compat or legacy option whose code path skips the strict check, so strictness appears enabled while that path avoids it. Mode crossover refers to debug, test or maintenance options that weaken enforcement when combined with normal serving options. The audit classifies options by where the code reads them, never by name, and it notes that options named debug, compat, legacy or test frequently turn out to be security-relevant.